**Where are the rollback and promote endpoints in the Claude Enterprise Plugins API? I can't find either.**

They aren't separate endpoints. Both are one call that sets the served version, meaning the version members receive. In the Python SDK:

```python
client = anthropic.Anthropic()

plugin = client.organization.plugins.update(
    "plugin_01Hq3vX8kZcN2mB7pR4tY9wL",
    served_version_id="pluginver_01Jd5sK2nQ8wE4rT6yU1iO3p",
)
```

An earlier version ID makes it a rollback. A newer ID promotes a build that was stored without being served. The key needs `write:plugins`.

Two limits apply. The plugin must be organization-owned, since a member-owned plugin returns `403`. Also, each successful call pins the plugin to the chosen version, so later uploads are stored but not served until someone chooses them. A pinned plugin cannot be unpinned, either through the API or in claude.ai.